Before a major release, the maker of a drone flight-planning tool wants the most accurate bug sweep available and will pay for it. Anthropic's internal defect-search benchmark on Claude Managed Agents points to Claude Fable 5.2 working alone, one session per part of the codebase, each session given the findings so far.

Measured before its release, Fable 5.2 alone had the highest mean F1 scores: 0.866 at `low` effort ($357 per run), 0.877 at `medium` ($378), and 0.909 at `high` ($563). Every one of those levels beat Claude Opus 5.5 alone at both `medium` (0.827, $200) and `high` (0.850, $236), for 1.5 to 2.8 times the cost.

For the top score, the team would run Fable 5.2 at `high`. With a tighter budget, Fable 5.2 at `low` still outscored Opus 5.5 at `high`, by 1.6 points for 1.5 times the cost.